**Case walk-through: a repository audit under Anthropic's Python orchestration mode**

A developer turns on the orchestration mode in Anthropic's Python example (Claude API, `claude-opus-5-6`) and asks for an audit of a large repository. The mode is a session switch that makes fan-out to parallel subagents, through a tool named Workflow, the default for substantive tasks. Here is what the example's instructions and limits mean for that request.

**Sizing.** The activation reminder, `MODE_ENTER`, asks for "the most exhaustive, correct answer rather than the fastest one". It also says that the workflow should be "sized to the problem's natural decomposition rather than the maximum the tool allows". If the audit divides into 40 distinct concerns, 40 subtasks is the fit, even though `MAX_TOTAL_SUBTASKS` permits 200 per Workflow call.

**Execution.** With `MAX_CONCURRENT = 10`, no more than 10 of those 40 subagents run simultaneously. In the PHP port they would run in sequence, because that port ignores the setting.

**Shell access.** Commands go through `bash_20250124`, the Anthropic-defined bash tool, which the example executes locally under these constants:

```python
BASH_TIMEOUT_SECONDS = 60
TOOL_RESULT_MAX_CHARS = 8000
```

**Results.** Subagents have a `report_findings` tool, so what they discover arrives as structured JSON and not as paragraphs of prose.

**Checking the work.** The Workflow description offers three quality patterns. A verification wave has a second set of agents check the first set's findings. A completeness critic is one agent that hunts for what the others missed. Multiphase sequencing runs phases as separate workflow calls, with results read between them.